Two setups in the JavaScript ecosystem currently fall outside what Anthropic's TypeScript library for the Claude API supports. One is an app built on React Native. The other is a test run inside Jest's `"jsdom"` environment. Tests that use the library belong in Jest's `"node"` environment, on Jest 28 or any later version. These limits apply to the Anthropic TypeScript SDK, installed as `@anthropic-ai/sdk`, and both exclusions describe its status at this time.